**Troubleshooting: a desktop extension is missing or off after moving Claude Desktop to Claude Enterprise**

When Claude Desktop migrates from a cloud provider to Claude Enterprise, local MCP servers and most desktop extensions come across automatically, alongside chats (shown as tasks), tasks, projects, and app preferences. The exceptions below explain gaps among the extensions.

*Every extension is gone.* No desktop extensions migrate when desktop extensions are off for the organization. The same happens when the Claude Enterprise configuration sets `isDesktopExtensionEnabled` to `false`, `isDesktopExtensionSignatureRequired` to `true`, or `developerModeEnabled` to `false`.

*Only some extensions are gone.* Extensions installed from the extension directory don't migrate. Neither do extensions whose `manifest.json` includes this fragment:

```json
{
  "server": {
    "type": "uv"
  }
}
```

Such an extension downloads its Python packages with the uv tool at install time. Both kinds can be added again in **Settings > Desktop app > Extensions**, if the organization's extension policy allows them. An extension that came from a `.mcpb` file can be re-added only if the user has that file.

*The extension is installed but off, and a notification appeared.* Settings marked sensitive, such as API keys, are not migrated. Where the user had typed a value into one, Claude installs the extension, leaves it off, and notifies the user. The fix is to type the value again in **Settings > Desktop app > Extensions** and then turn the extension on.

*The extension's tools are switched differently.* The on/off switches of a desktop extension's tools don't migrate, and users set them again afterward.